A developer at a logistics firm builds an internal dashboard that shows how the company's Claude Enterprise organization is configured. She wants each tile to say "checked at" with an honest time, and she has been stamping tiles with her server's clock because she assumes the data comes from a nightly snapshot.

The Compliance API Security posture endpoint works differently: it evaluates every security control at the moment it is called. The `evaluated_at` field in the response holds the time of that evaluation, so it is the right value for her label. She calls it with a Compliance Access Key holding `read:compliance_org_data` or `read:org_audit`:

```bash
curl --fail-with-body -sS \
  "https://api.anthropic.com/v1/compliance/organizations/91012d09-e48b-438e-a489-1bebfd8fa6f9/security_posture" \
  -H "x-api-key: $ANTHROPIC_COMPLIANCE_ACCESS_KEY" \
  -H "anthropic-version: 2026-10-21"
```

The response carries a value such as `"evaluated_at": "2027-02-09T09:00:02.417305Z"`, which she displays on the tile.